The finance coordinator at a youth theater has been asked to gather whatever the development director needs so Claude can draft a report to a funder. He wants to collect everything in one pass.

For the `/grant-reporting` skill in Claude for Nonprofits, used in Claude Cowork, he should pull together four things:

- the funder's report form or template
- the award letter or grant agreement
- the outcomes for the reporting period
- spending by budget line

Claude reports the outcomes against each goal in the award letter and the spending against each budget line, and the draft follows the funder's form. If the report calls for a figure or explanation that these documents don't contain, Claude marks the spot with a bracketed placeholder for the theater's staff to fill in.